An Azure subscription owner at a hospital supply distributor is giving colleagues access to a Foundry resource so that the Claude Office add-in can call it without keys. The role picker shows several similar names, and she must choose one. The claude-for-msft-365-install plugin specifies **Cognitive Services User**, the data-plane role for direct model inference. On the keyless path Azure authorizes each call by this role on the resource.

The look-alikes are wrong for stated reasons. *Cognitive Services OpenAI User* covers OpenAI models only. *Foundry User* / *Azure AI User* is the renamed role for the Foundry agent and project plane, which is a different data plane.

She assigns the role in Azure Portal by opening the Foundry resource and going to *Access control (IAM)*, granting Cognitive Services User to each user of the add-in.